N26 saw several operational effects after adopting Claude, according to Anthropic's customer story about the bank. Manual processing time and backlogs decreased significantly, which let teams focus on higher-value work. Customers received faster answers and quicker resolution on critical issues. The accuracy and traceability of decision-making also improved, meeting the high standards required in the highly regulated banking sector.